Inside an `async def` function, Claude API calls go through a client designed for async code. The Anthropic Python SDK includes one, and httpx2 is the HTTP backend that it uses by default. It can be stored in a variable or entered with `async with`, since it works as an async context manager. Its name is `AsyncAnthropic`.

```python
import anthropic

async_client = anthropic.AsyncAnthropic()

async def run():
    async with anthropic.AsyncAnthropic() as client:
        ...
```